The `cocounsel-legal:deep-research` skill, which runs Westlaw Deep Research in the CoCounsel Legal plugin, redirects four kinds of request to two other products. Analytics requests, such as "How often has Justice Scalia ruled in favor of…?", go to Litigation Analytics on Westlaw, as do requests for information about specific judges, attorneys, or parties. Drafting legal documents, forms, or templates goes to CoCounsel, and so do commands for execution of tasks.